MCP tunnels are a Claude Platform feature that gives Anthropic's back end a route to MCP servers hosted inside your private network. A connector in your network, cloudflared, dials out and keeps the connection open, and MCP requests come in over it, so no inbound port is opened. The feature is in research preview, and you must request access at https://claude.com/form/mcp-tunnels before trying it. Claude Enterprise has its own, separate guidance for MCP tunnels.